**API or Console for an organization webhook endpoint?**

Your role and the event types decide whether you can skip the Admin API. For events about customer-managed encryption keys or customer-owned storage buckets, an account with the `admin` organization role can manage organization webhook endpoints (Claude API, beta) in the browser. Save the signing secret as soon as it appears, since it's shown once at creation and once per replacement. The place to do this is the **Organization** tab of the Claude Console's Webhooks page, platform.claude.com/settings/webhooks.